**Worked Example: Paging Through Results in `example_search_users`**

`example_search_users` is the fictional tool in the mcp-builder skill's Node/TypeScript MCP Server Implementation Guide (anthropics/skills repository), which applies to projects already using v1 of `@modelcontextprotocol/sdk`. Its Zod input schema has two paging fields: `limit: z.number().int().min(1).max(100).default(20)` caps the page size, and `offset: z.number().int().min(0).default(0)` counts the results to skip.

Once the API has answered, the handler builds this object:

```typescript
const output = {
  total,
  count: users.length,
  offset: params.offset,
  users: users.map((user: any) => ({
    id: user.id,
    name: user.name,
    email: user.email,
    ...(user.team ? { team: user.team } : {}),
    active: user.active ?? true
  })),
  has_more: total > params.offset + users.length,
  ...(total > params.offset + users.length ? {
    next_offset: params.offset + users.length
  } : {})
};
```

Suppose a query matches 45 users and each full page returns 20.

- **First call, defaults:** `offset` is 0 and `count` is 20. Since 45 > 20, `has_more` is true and `next_offset` is 20.
- **Second call, `offset` 20:** 20 more users arrive. Since 45 > 40, `has_more` is true and `next_offset` is 40.
- **Third call, `offset` 40:** 5 users arrive. The test 45 > 45 fails, so `has_more` is false and `next_offset` is left out of the object.

The conditional spread that drops `next_offset` is also used per user: a record without a team gets no `team` key. A record with no `active` value receives `true` through the `??` operator.

Each of these pages goes back in two forms, as `{ content: [{ type: "text", text: textContent }], structuredContent: output }`. The `content` array holds the text version, and `structuredContent`, which the guide labels the modern pattern for structured data, holds the object itself.